**Q: We've got database schemas and a very long API document that Claude should be able to look at while it works. Where do those go in a skill?**

A: They belong in the skill's `references/` folder. The skill-creator skill in Anthropic's financial-services repository reserves that folder for documentation Claude should consult while working, including database schemas, API documentation, domain knowledge, company policies and detailed workflow guides. Two of its example files are `references/finance.md` for financial schemas and `references/api_docs.md` for API specifications. References keep SKILL.md, the skill's required instruction file, lean because they are loaded only when Claude determines they are needed. If files are large (over 10k words), its best practice is to include grep search patterns in SKILL.md.